Ultrareview in Claude Code handled branchless checkouts differently before v2.1.221. On a checkout with a detached HEAD and no branches, those versions attempted to review every tracked file, and the upload failed. From v2.1.221, `/code-review ultra` and `claude ultrareview` refuse before the cloud session starts, with the message `Your checkout has no branches (detached HEAD only), which cloud review can't bundle`, followed by advice to create a branch with `git checkout -b <name>`.